**Q: What do the admin toggles "Interactive content" and "Let Claude work across apps" map to in the Compliance API?**

Look for these two names in the `settings` array returned by the Claude Compliance API's `GET /v1/compliance/organizations/{organization_id}/settings`. "Interactive content" is `third_party_interactive_content_enabled`, a boolean that reports whether Claude can show maps, images, and other visual content from third-party services. "Let Claude work across apps" is `work_across_apps_enabled`, a boolean that reports whether Claude can share context between apps such as Excel and PowerPoint. The values are the ones currently in force after all policies are applied, so a mismatch with what the admin console has configured is possible.